**Worked Example: One Session in a Custom Android Video App**

Consider a team building an Android app on the Zoom Video SDK, following the primary implementation path in the Android Video SDK overview of the Zoom plugin. That plugin is a partner-built Claude plugin in Anthropic's knowledge-work-plugins repository. The overview gives four steps, and a single session passes through all of them.

**The backend acts first.** Using the Video SDK Key/Secret, the team's server generates a Video SDK token that is short-lived.

**The app enters the session.** On the phone, the app initializes the SDK and joins by supplying a `sessionName` together with the token.

**Events drive the screen.** The app has bound SDK events to its UI state. When a second participant joins, a user join event updates the interface. Later changes to video, audio or share do the same, and so does the event for that participant leaving. The plugin's skill covers this management of join/leave and participant state through Video SDK events.

**The app controls media and cleans up.** Media is started and stopped explicitly by the app. When the user leaves, the app cleans up SDK resources.

Should the team add more features, the same skill covers them. Besides camera and microphone, its scope includes the share, chat and command paths, and raw data paths that are optional.